Any response other than success or `409 plugin_name_taken` to a resent Create a plugin request in the Claude Platform Plugins API is handled by its status, as for any failed upload. For `400`, `401`, `403`, or `413`, fix the cause. For `429`, wait for the time in `retry-after` and send again. A `503` with `error_code: "registration_pending"` means the plugin was stored and its registration must be run again. Another `5xx` or a missing response means the upload might have been stored, so the check starts over.